Tomás operates a data-cleanup agent whose turns sometimes pause. Before continuing one, he measures the size of the follow-up request, and he wants his alerts to label the failures specific to that step.

The Claude API's beta `POST /v1/messages/count_tokens` endpoint accepts a `resumption` parameter so that the request continuing a paused turn can be counted. That request must match the paused request in the fields the endpoint accepts, and counting does not use the token up. Five resumption codes can appear in `error.details.error_code`:

- `resumption_request_changed` (HTTP status 400)
- `resumption_token_invalid` (HTTP status 400)
- `resumption_token_required` (HTTP status 400)
- `resumption_token_unusable` (HTTP status 400)
- `resumption_token_check_unavailable` (HTTP status 529)

Tomás adds all five strings to his alert rules. He notes that only `resumption_token_check_unavailable` arrives with 529, while the other four share 400.